AWS Marketplace, at https://aws.amazon.com/marketplace, handles the commercial side of Claude Platform on AWS, the service in which Claude models run on Anthropic-managed infrastructure and are accessed through an AWS account. Customers go there to manage the subscription and its billing, and AWS is the invoicing party. The pricing for the service includes Claude Consumption Unit rates, published with Anthropic's Claude Platform on AWS pricing.